**`--disallowedTools`, `--disallowed-tools` (Claude Code CLI)**

`--disallowedTools` sets deny rules for a session that runs on the machine where you start it. A bare tool name removes the matching tools from Claude's context: `"Edit"` removes Edit, `"*"` removes every tool, and `"mcp__*"` removes every MCP tool. As an exception, `EndConversation` stays while any other tool remains. A scoped rule such as `Bash(rm *)` works differently, leaving the tool available and denying only calls that match as written.

```bash
claude --disallowedTools "Bash(git log *)" "Bash(git diff *)" "Edit"
```